`ant beta:worker poll` is the CLI command that runs a worker for a self-hosted Claude Managed Agents environment, the type where tools execute on infrastructure you control. It is one of two ways to do the job. The other, and the primary path, is `EnvironmentWorker.run()` in the Anthropic SDK. Either one comes third in the setup order: create the environment with `config: {type: "self_hosted"}`, generate its environment key in the Console, then start the worker yourself.